Even a customer whose tokens you renew on schedule reaches a fixed end date. In Claude Platform Linked billing (beta), the refresh token is good for no more than 1 year from the code exchange, however many refreshes happen in between. The access token runs on a shorter clock of 1 hour at most. To schedule both, read the lifetimes, in seconds, from `expires_in` and `refresh_token_expires_in` in each refresh response.